**What the Ruby MCP tutorial client does at startup**

The Ruby client from the Model Context Protocol (MCP) tutorial "Build an MCP client" (`client.rb`) does three things in order when it starts. First it connects to the MCP server named on the command line. Next it lists the tools that the server makes available. Last, it opens an interactive chat session, in which the user types queries, watches tool executions as they are reported, and reads responses from Claude.